The 4D framework is the approach to collaborating with AI taught in AI Fluency: Framework and foundations on Claude Academy. It has four components, each beginning with the letter D: Delegation, Description, Discernment, and Diligence. Learners use the framework toward the stated aim of working with AI effectively, efficiently, ethically, and safely.